Estimating the storage and memory impact of encrypting fields in a MongoDB collection is covered by one skill in the MongoDB Atlas (Managed MCP) plugin, listed in the Claude marketplace. The estimate is meant for collections with Queryable Encryption (QE) enabled. Collections that rely on Client-Side Field Level Encryption (CSFLE) are excluded, and the skill should not be applied to them. Its name is `mongodb-qe-size-estimation`.